**Allow plugin-listed web requests and Use the internet while making files**

**Allow plugin-listed web requests** and **Use the internet while making files** are settings in Claude under **Settings > Capabilities**. Some accounts show the second one as **Allow network egress**. On a Pro, Max, or Ultra plan, Claude usually needs both turned on to reach the public websites where some Claude Science plugins look things up. On Team and Enterprise plans, these settings are controlled by an Owner.